**Q: Which current Claude model responds fastest? And can I treat the ranking as a fixed response time?**

Claude Haiku 5.5 is rated Fastest. Claude Sonnet 5.6 comes next with a rating of Fast, and Claude Opus 5.6 and Claude Fable 5.2 are both rated Moderate.

These labels are comparative latency ratings, so they describe the four models relative to each other in the current lineup and are not response times. What you actually observe depends on three things in your own requests: how long the prompt is, how long the output is, and the thinking effort, meaning the effort level that steers how much the model thinks. Use the ratings to order the models, and account for those three factors when estimating latency for your workload.